A freelance event organizer wants to invite a manufacturing firm to sponsor a trade conference. She knows the firm's website address but has no idea who works there or how to write to them, and the one email address she was handed at a dinner might be wrong.

Hunter, a plugin listed in the Claude marketplace at claude.com/marketplace/plugins/hunter, covers each part of her problem. Its listing says it can search contacts by domain, meaning the company's web address, so the firm's website gives her a starting point. It finds professional email addresses and also verifies them, which applies to the doubtful address from the dinner. It enriches company and person data as well, adding detail to what she already holds about the firm and its people.

To use it, she installs Hunter from that marketplace page. The searching, verifying and enriching then happen directly in Claude.